**If MCP Events has no flow control in the protocol, what actually slows things down when my client can't keep up?**

The transport and the server do. The MCP Events extension (SEP-3415, created 2026-10-05, Final) relies first on transport-level backpressure: TCP flow control throttles the server when your client stops reading from the connection, and OS pipe buffers have the same effect on stdio. Frequency is also under the server's control. In push mode (`events/stream`), the server decides how often it checks upstream sources and delivers events. In poll mode (`events/poll`), the server can throttle the client explicitly through `nextPollMs`.